**Q: I have a Developer API key. How much editing do Anthropic's Claude code samples need before they run with it?**

Often none. Set the `ANTHROPIC_API_KEY` environment variable to your key first. The SDK samples, the CLI samples, and those cURL samples that send the `x-api-key` header all read that variable.

One condition adds a step for these samples. If your key is scoped to the organization, meaning it works in several workspaces, every Claude API sample must also name a workspace, which you do with the `anthropic-workspace-id` header. A key scoped to one workspace can skip that header. cURL samples that use CLI sign-in are a separate case, because their `Authorization` header needs changing.